**`--load-ramp` (MCP Inspector CLI)**

`--load-ramp <from>:<to>:<sec>` builds a staircase of load stages for an MCP Inspector load test. The number of stages is `sec / --load-step-duration`, and their levels are spaced evenly from `from` to `to`, with both ends included. The ramp uses stairs instead of a continuous slope so that each level lasts long enough to measure and gets its own summary row. This run climbs from 50 to 500 calls per second over two minutes in 10-second stairs, over 200 workers, and stops at the first stage whose p99 exceeds 250 ms:

```bash
mcp-inspector --cli <server> --method tools/call --tool-name search \
  --tool-arg query=mcp --load --load-ramp 50:500:120 --load-step-duration 10 \
  --load-step-by rate --load-concurrency 200 --load-max-p99 250 --load-stop-on-breach
```